A robotics manufacturer runs a provisioning job after every deploy, and the job registers Claude's settings for a list of Slack channels. The developer worries about the second run: will it wipe a channel's other settings, or leave everything untouched?

Neither happens. The job uses the Claude Tag API (beta, Claude Enterprise organizations only), which configures Claude Tag, meaning Claude working as a teammate in Slack. For a channel that is already set up, `slack_channels.create` replaces the settings sent and keeps the rest. In the Python SDK:

```python
client = anthropic.Anthropic()

client.beta.organization.claude_tag.slack_channels.create(
    slack={"workspace_id": "T01ABCD2EFG", "channel_id": "C05HJKL6MNP"},
    settings={"instructions": "Keep answers brief."},
)
```

Here any stored `instructions` are replaced, while settings such as `model` and `reply_mode` remain. The job should send only values it means to overwrite, and it cannot count on clearing a setting by omitting it.